**Q: Our build image has no git in it. I assume I have to add it before Claude Code plugin evals will work?**

No, git isn't mandatory. On a machine without git, `claude plugin eval`, the Claude Code command that tests a plugin against eval cases, runs normally. The requirement only applies when git is present: it must then be Git 2.31 or later. An older git causes `claude plugin eval` to stop before it runs a single case. So an image with no git works, an image with Git 2.31 or newer works, and an image with an earlier git does not. If you do add git or inherit it from a base image, check what you have:

```bash
git --version
```